**Q: Most of our infrastructure is in London (`eu-west-2`). Can the EFS storage bucket go there, or can I start elsewhere and move it?**

Neither works. For customer-owned storage in Enterprise Frontier Safeguards (EFS, in beta) on Amazon S3, the bucket and its KMS key must be in one of seven AWS regions: `us-east-1` (recommended), `us-east-2`, `us-west-2`, `eu-central-1`, `eu-west-1`, `ap-northeast-1`, or `ap-southeast-2`. The list doesn't include `eu-west-2`, and you can't change a bucket's region later.

The choice controls one thing, which is where your cloud provider stores the bucket's objects. It doesn't change where model inference runs or where Anthropic processes your data.